**Q: Writing a parser. Does listing plugin marketplaces give me a bare JSON array?**

It gives you an object that wraps the array. When List Plugin Marketplaces (`GET /v1/organizations/plugin_marketplaces` in the Claude API) succeeds, the status is HTTP 200 and the JSON body has two top-level fields:

- `data` is the array of plugin marketplace objects, newest first.
- `next_page` is either a string token or null. The token, such as `page_MjAyNi0wOS0xNlQxNDowNTowOVo`, goes in the `page` query parameter of the following request.

Your parser should iterate over `data` and allow for null in `next_page`. The endpoint is part of the Plugins API, available to Claude Enterprise organizations only, and not to Claude Platform (Claude Console) organizations or organizations with HIPAA readiness enabled.